**I copied our config from an existing install to bring up another Claude Enterprise MCP tunnel, and the tunnel client logs `invalid credential`. What did I likely carry over?**

Check two values that can mismatch between an install and its tunnel. One is the tunnel ID: compare yours with the tunnel's page in claude.ai, and if they differ, follow the procedure to correct the wrong tunnel domain or ID. The other is the connect token: if it belongs to another tunnel, replace it. The old token is listed on that other tunnel's page, and you should revoke it only if no install there uses it. Since you copied from an existing install, check whether that install still uses the token.